A Claude app eval, in the sense used by the `claude-api` skill's `/claude-api build-eval` command, has three components. The first is a set of input examples. The second is a way to run the application against each of those inputs, often called the runner. The third is a way to grade each output that comes back. For a summarizer built on Claude, that could mean a folder of articles, a script that summarizes each one, and a method for scoring every summary.